Consider an attestation manager whose email address changes. Security posture activities recorded earlier in the Compliance API Activity Feed show the address held at that time in `actor.email_address`, so an allowlist built on addresses may not match them. Anthropic's sample rule for unexpected attestation editors keeps the list in your SIEM (security information and event management system) and matches people on `actor.user_id`.